Claude Sonnet 5.5 cost 87% less per solved task than Claude Sonnet 5 on Anthropic's SWE-bench Pro coding subset at default effort, and 85% less when priced at Sonnet 5's rates. Claude Opus 5.5 cost 78% less than Claude Opus 5, or about 69% less at Opus 5's prices, so most of each saving survives the repricing. These figures depend on the work. Typical workloads save 40% with the Opus upgrade, and most work saves up to 30% with the Sonnet upgrade.